Race staff for a city marathon analyze runner split times with an assistant on `claude-sonnet-5-6`. They work in bursts, with a long lunch or a weekend in between. The developer is searching for a special kind of sandbox for scripts that call the timing tool, plus rules on how long it lasts.

No special kind exists. Programmatic tool calling, the Claude API feature that lets Claude's code call a developer's tools, runs in the ordinary containers of the code execution tool (version `code_execution_20260120` or later). Those containers expire 30 days after creation. When one sits inactive for about 5 minutes it is checkpointed, and any request that sends its ID inside the 30-day window restores it. The developer therefore saves the `id` from the response's `container` field and sends it when staff return. A break is fine, but a container 30 days past its creation has expired.